**Command-line parameters of qc_analysis.py**

`qc_analysis.py`, the pipeline script of the single-cell-rna-qc skill in Anthropic's Bio-Research plugin (anthropics/knowledge-work-plugins), accepts these parameters:

- `--output-dir`: output directory
- `--mad-counts`, `--mad-genes`, `--mad-mt`: MAD (median absolute deviation) thresholds for counts, genes and MT%, the mitochondrial percentage
- `--mt-threshold`: hard mitochondrial % cutoff
- `--min-cells`: gene filtering threshold
- `--mt-pattern`, `--ribo-pattern`, `--hb-pattern`: gene name patterns for different species

Running the script with `--help` displays the current default values.